A tunnel stack is what you deploy in a private network so that it can attach to an MCP tunnel on Claude Platform. It has two containers. One is cloudflared, the open-source tunnel connector from Cloudflare, and the other is the proxy, a routing component supplied by Anthropic. The feature is in research preview, so access has to be requested first at https://claude.com/form/mcp-tunnels. Claude Enterprise users should read the separate MCP tunnels documentation written for that product.